# Pull Request Checklist: Turning On OpenTelemetry Tracing for the Anthropic Python SDK

Run through this list before merging a change that adds OpenTelemetry tracing to Python code that calls Claude. A *span* is the record of one traced operation, and a *tracer provider* is the OpenTelemetry object that span processors are attached to.

**1. The imports are complete.** Console tracing needs `Anthropic` from `anthropic`, `trace` from `opentelemetry`, `TracerProvider` from `opentelemetry.sdk.trace`, and both `ConsoleSpanExporter` and `SimpleSpanProcessor` from `opentelemetry.sdk.trace.export`.

**2. All four setup steps are present.** The change should create a `TracerProvider()`, give it a span processor, register it with `trace.set_tracer_provider(provider)`, and then call the API through an ordinary `Anthropic()` client.

**3. The output goes where the author expects.** Wrapping `ConsoleSpanExporter()` in `SimpleSpanProcessor` prints each span to the console.

**4. Registration comes early enough.** The provider must be registered before the first call that should be traced, so look for any Claude request that runs ahead of `trace.set_tracer_provider(...)`.

**5. Opt-outs are deliberate.** A client built with `open_telemetry=False` emits no spans, and the setting covers that one client only. Confirm that each such client is meant to be silent.

A change that passes every item looks like this:

```python
from anthropic import Anthropic
from opentelemetry import trace
from opentelemetry.sdk.trace import TracerProvider
from opentelemetry.sdk.trace.export import ConsoleSpanExporter, SimpleSpanProcessor

provider = TracerProvider()
provider.add_span_processor(SimpleSpanProcessor(ConsoleSpanExporter()))
trace.set_tracer_provider(provider)

client = Anthropic()
quiet_client = Anthropic(open_telemetry=False)

message = client.messages.create(
    model="claude-opus-5-6",
    max_tokens=1024,
    messages=[{"role": "user", "content": "Hello, Claude"}],
)
```

Here the `claude-opus-5-6` request made through `client` is traced and printed, while requests sent through `quiet_client` produce no spans.